Revenue measured against both the firm's estimate and consensus opens the paragraph: "Q[X] revenue of $X.XB exceeded our $X.XB estimate by X% and consensus by X%, driven primarily by [specific driver]." Segment year-over-year growth versus estimates comes next, followed by what management highlighted. The last sentence begins "The beat demonstrates [thesis point]", tying the quarter back to the investment thesis. This wording is the example results bullet for page 1 in the earnings-analysis skill's template, in Anthropic's anthropics/financial-services repository.